A merged pull request, a passing CI (continuous integration) test check and an approving review together mark a healthy end to the Claude Managed Agents issue-to-PR cookbook, `CMA_orchestrate_issue_to_pr.py`. In the mock maintainer workflow from the orchestrate example data of anthropics/claude-cookbooks, these appear as `state: merged`, `ci/test: pass` and a review marked `APPROVED`. All three can be read from one mock state file, `.gh-state/pr_101.json`.